An error code on screen doesn't always mean that agent creation failed. When you create an agent from a Markdown file on your self-hosted Claude Managed Agents server, the first thing printed is a warning with a `404`, and the agent is created right after it. The command is `ant apply` from the `ant` CLI, and its warning says that it `could not determine the organization and workspace`. Expect that message on a server of your own.